`PLAN.md` in `examples/support-desk/example-run/as-tool/plan/` of the GitHub repository anthropics/single-agent-loop-kit is a single loop plan that Claude Code wrote from an audit dated 2026-10-09. The audit covered the support-desk example, a multi-agent support app, at commit 0610370. For each of the app's seven agents (router, orders, shipping, returns, account, diagnostics and claims), the plan records a verdict, a one-sentence reason, evidence and a confidence level. The verdicts take the forms `main`, `merge:<agent>`, `fold`, `as-tool` and `keep`.